A filter in a landscaping franchise's reporting tool matches the exact string `cowork`, and managers say the totals omit work they began in a web browser.

The Compliance API, whose session endpoints serve Claude Enterprise organizations, identifies Cowork with two `product_surface` values. The value `cowork` means Cowork in Claude Desktop, running on the user's machine; these are local sessions, returned by `/v1/compliance/apps/sessions/local`. The value `cowork_remote` means Cowork running in the cloud in Anthropic-managed environments; these are remote sessions, returned by `/v1/compliance/apps/sessions/remote`.

Sessions started on claude.ai web or mobile fall under `cowork_remote`, and so do cloud runs of Cowork scheduled tasks. To count all of them, the tool queries both endpoint families and accepts both values. Coverage is stable for each.